An operations analyst named Hana wrote a script that stops long-running memory reorganization jobs and then prints "stopped" no matter what comes back. Her teammate asks whether a job might have finished in the instant before the stop request arrived, and the script can't answer.

The Claude API's Dreams API (research preview) reports this in the reply. A dream is an asynchronous job that writes a reorganized version of a memory store. When Hana sends `POST /v1/dreams/{dream_id}/cancel`, the response shows `status` as `canceled`, unless the dream reached `completed` or `failed` first. Her script should read `status` from the returned object and print that value. It should also handle errors, since a cancel aimed at a dream that is already `completed` or `failed` returns a 400 error.